**Q: My prompt works on the two examples I tried by hand, so I'm not sure what the Evaluation tool would add. What's it for?**

It helps you see how a prompt performs beyond a couple of hand-picked inputs. The evaluation in the July 2, 2024 Claude Cookbook guide "Retrieval augmented generation" lists three uses of the Evaluation tool for prompts:

1. Identifying edge cases where your prompt might not work well.
2. Rating individual results to assess performance.
3. Reviewing results across test cases to check that they are consistent.

The purpose is to use those findings to refine the prompt and build a more robust application.